**Should I patch the library copied into our `vendor/` folder?**

*It showed up in my search while upgrading the `anthropic` Python SDK from 0.x to 1.x, and so did files in my virtualenv. Fixing them looks easy enough.*

Leave both alone. Installed packages and vendored third-party code are never edited in this upgrade, however simple the change appears. Those matches also show that the search was too wide. The inventory search uses ripgrep as `rg -n -F` for literal strings, and it excludes four kinds of location: virtualenvs, `.git`, build output and vendored code. Narrow the search to your own files and run it again, for example:

```bash
rg -n -F 'with_raw_response' src/
```

The matches that remain in your own code form the hit list to classify and work through.